**Setting up a backend service that creates Claude API user profiles. What scope and role should its token have?**

Give it an access token with the `workspace:developer` scope, and make sure the credential also has the developer role or higher. Both conditions apply to creating user profiles and to managing them afterward. The token has to be for the organization that serves your end customers, since that organization is where the user profiles (one per end customer) are created.

Workload Identity Federation is one way to obtain such a token. There's no reason to request an Admin API key for this service, because creating and managing user profiles doesn't need one.